**Q: If I ask the email-agent demo for a new one-click button, I assume Claude is supposed to write the file straight away and call it done?**

Writing the file is only the middle of the process. When a user requests an action template, the action-creator skill in Anthropic's claude-agent-sdk-demos repository tells Claude to follow five steps:

1. Clarify the user's context: their vendors, customers and teams, their specific workflows, and which parameters vary per execution.
2. Write the TypeScript file in `agent/custom_scripts/actions/`.
3. Create that file with the Write tool.
4. Test the parameters by ensuring that all required ones are defined.
5. Confirm with the user that the action matches their workflow.

The instructions therefore put clarification before any code and a confirmation with you at the end.